A Go developer who wants to decide what Claude reads after a tool fails should deal with the failure inside the tool's handler function and hand back an ordinary result carrying the chosen content. Returning the error instead triggers an internal conversion into a tool result flagged `is_error: true`, and there is currently no supported point for stepping in before it is sent. This limitation belongs to the beta tool runner in Anthropic's Go SDK, which executes tools when Claude calls them.